An @-mention in Claude Code attaches a file directly to the user's message. When a file is only named, Claude has to make a Read call, the tool call that loads a file into the conversation, and may first have to search for it. The @-mention saves that Read call, or the search if Claude would have had to go find the file. Lydia Hallie recommends the practice in her August 2026 article on efficient Claude Code sessions.